To send the user's browser to your allowlisted host while Anthropic's back end uses a Claude Platform MCP tunnel (research preview), the authorization server advertises two hostnames. `authorization_endpoint` is `https://<your-allowlisted-host>/authorize`. On the tunnel side, `issuer` is `https://auth.<tunnel-domain>`, `token_endpoint` is `https://auth.<tunnel-domain>/token`, and `registration_endpoint` is `https://auth.<tunnel-domain>/register`. A sample configuration additionally gives `code_challenge_methods_supported` the value `["S256"]`. These fields go in the response from `/.well-known/oauth-authorization-server`.